After a kickoff call about renovating a clinic's waiting room, a project coordinator has two pages of scrappy notes. Nobody has written down what finished looks like, what is out of scope, who is responsible for each part, or which questions are still unsettled. She needs one document the team can work from.

The `google-docs-brief-builder` skill is meant for this step. It ships in Google Docs Skills - Automations.app, a plugin by Automations.app in the Claude marketplace, and it turns rough notes into a Google Docs project brief. The brief has four named ingredients: testable outcomes, boundaries, owners and open decisions. Those line up with her gaps, in order: a checkable definition of finished, the limits of the work, the people responsible, and the choices not yet made. Her rough notes are the input, and the project brief is the result.